**A missing `Content-Type` header on Bedrock streams**

`Content-Type` on an Amazon Bedrock streaming response is normally `application/vnd.amazon.eventstream`. If a gateway drops the header or leaves it blank, Claude Code assumes the body is Bedrock's event stream and decodes it accordingly. A body that the gateway passed through unmodified therefore keeps streaming. The assumption fails when the gateway has also re-emitted the stream as server-sent events, which Claude Code then can't decode.